Given a choice between a tiny thumbnail and a full-size version of the same picture, upload the bigger one to Claude. Low resolution and small dimensions are both things to steer away from when a better copy is available. The size recommended for best results with Claude is at least 1000x1000 pixels, so a 300x300 copy falls well short of it.